**How to request end-customer ZDR for an AWS account with the AWS CLI**

Zero data retention (ZDR) for end customers, meaning the customers your company serves with Claude, starts on Amazon Bedrock with an access request in AWS. These steps use the command line.

**Prerequisites.** Install AWS CLI 2.42.0 or later. Use a role in the account that may run the commands below and that has both `sts:GetWebIdentityToken` and `sts:TagGetWebIdentityToken`. At least one hour must remain in your AWS session, so the role has to allow sessions longer than an hour.

**1. Enable outbound identity federation.** This lets AWS confirm to Anthropic that you own the account.

```bash
aws iam enable-outbound-web-identity-federation
```

If the reply is a `FeatureEnabled` error, federation was on already and you can continue.

**2. Apply to the program.**

```bash
aws bedrock start-trusted-access-program-account-application \
  --program-identifier anthropic-zdr-platform \
  --region us-east-1
```

Copy the `applicationToken` from the response. A `ResourceNotFoundException` tells you that AWS doesn't offer the program to this account; in that case, pass the AWS account ID to your Anthropic account team.

**3. Hand off to the admin.** Insert the token into this link:

```text
https://portal.anthropic.com/partner-login/aws#applicationToken=<application token>
```

Send it as a secret to the admin who can accept the terms. The link is valid for an hour. Include three more things in the handoff: the AWS account ID, the Anthropic organization the admin should sign in to, and the instructions for linking the account and accepting the terms in the Anthropic Verification Portal.